Listing the event history is the second step of recovery after a Claude Managed Agents (beta) stream drops during a live text preview; reopening the stream is the first. The history, available at `GET /v1/sessions/{session_id}/events` for a session, includes any buffered events emitted while the client was disconnected. Among them is the `agent.message` that the preview was waiting for. The preview's `event_delta` events are not replayed, so the deltas are lost while the response itself is recovered.